**Which tool output is untrusted, and where do I put it?**

*For async tools on the Claude API, I was going to paste late-arriving output into the system prompt so Claude notices it. Also, do I only need to distrust the late stuff?*

Skip the system prompt idea. Tool output belongs inside `tool_result` blocks, and it should stay out of both `system` prompts and plain user `text` blocks.

On trust, the answer is all of it. That covers an async call's first result, its late results (those that arrive later in the conversation than the call), and whatever any other tool returns while a call is running. Any of these can carry outside text such as an email or build log, and text from another tool can look like the running call's result.